After asking Claude Opus 5.5 for fast mode, the premium-priced option for higher output tokens per second, a developer may want proof of how the request was actually served. The Messages API puts the answer next to the token counts: inside `usage`, a `speed` field reads `"fast"` or `"standard"`. Python SDK code reaches it as `response.usage.speed`.

```python
client = anthropic.Anthropic()

response = client.messages.create(
    model="claude-opus-5-5",
    max_tokens=1024,
    speed="fast",
    messages=[{"role": "user", "content": "Summarize this changelog"}],
)

ran_fast = response.usage.speed == "fast"
```